**Worked example: planning state for a Contact Center App in the Zoom client**

Suppose a developer is building a Contact Center App that runs inside the Zoom client and asks about "onengagementcontextchange". That phrase is one of the triggers listed by the `contact-center/web` skill in the partner-built Zoom plugin, found in Anthropic's knowledge-work-plugins repository on GitHub. The skill's other triggers are "contact center web", "zcc web sdk", "getengagementcontext web", "contact center smart embed" and "zcc-init-config-request". Its metadata marks it `user-invocable: false`.

**Step 1: identify the API surface.** For a Contact Center App in the Zoom client, the skill says the integration uses the Zoom Apps SDK engagement APIs and events. The developer therefore plans around that SDK.

**Step 2: choose how to persist state.** Imagine the app keeps some working state for each of two engagements. A hard guardrail in the skill says to persist state by `engagementId`, so the developer stores each engagement's state under its own `engagementId`.

**Step 3: plan for switches.** A second hard guardrail reads: "Expect context switching and background app behavior." The developer designs on the assumption that the context can switch between the two engagements and that the app may be in the background.

**Step 4: follow the chain for details.** For in-client app APIs and auth flows, `contact-center/web` points to the plugin's `zoom-apps-sdk` skill. If the work turns to identity and OAuth, it points to the `oauth` skill.